Halfway through a batch of holiday posts for a candle maker, Canva starts refusing requests. Some designs are finished, others are not, and she needs to know what happens next.

The canva-creator skill in Anthropic's small-business plugin covers the case where Canva's quota is hit despite budgeting and pacing. It tells Claude to stop, show the progress so far, and ask the owner to choose among three paths:

1. Drop to single candidates, one design per calendar row.
2. Pause an hour.
3. Move on to captions with what is done.

Looping on retries is the behavior to avoid. In the bad example from the skill's gotchas file, `RATE_LIMIT_EXCEEDED` leads to a retry loop and a blocked owner. The file gives Canva's cap as 100 API requests per minute per token. The choice of path belongs to the candle maker.